**Theme over source: the editorial logic in the Field monitor prompt (Claude Managed Agents)**

A list of links reports where things were published, and a brief reports what moved. The prompt of Field monitor, a Claude Managed Agents template that writes weekly digests on a technical topic, aims at the second kind of document through three rules.

The first rule is a filter. Suppose a week yields a paper confirming a familiar result on a fresh benchmark, and a blog post from a team that shipped a system to production and described its failures. Under the prompt, the paper is noise and the post is signal.

The second rule governs grouping. Surviving posts form clusters, meaning sets of items that share a theme wherever they appeared. Each cluster is named for the claim or shift it represents. "Inference-time scaling beats more params for reasoning" qualifies because it asserts something; "5 papers about o-series models" merely counts documents, and the prompt rejects that style.

The third rule fixes a cluster's contents: one paragraph of synthesis, the 2-3 strongest sources, and a "so what" line. That line answers a practical question, namely whether a builder should do something differently today or whether the result remains lab-only.

People are handled outside the clusters. The prompt calls for a separate list, the "who to follow" delta, covering authors whose posts generated the most discussion during the window. HN points, citations and RT velocity are the measures it names.

The finished product is a digest page carrying a date, written to Notion in the team's field-watch database.